Facing an empty editor, a developer at a gardening app knows what she wants: Claude should turn a user's description of a sick plant into a short care plan. Her first attempt is one vague sentence. She has been borrowing prompt templates from forums, and none of them match plant care.

The prompt generator in the Developer Console is made for this starting point. Available since May 10, 2024, the tool helps developers guide Claude to generate high-quality prompts tailored to their specific tasks. Claude writes the prompt, and the developer steers it toward the job at hand. She opens the prompt generator in the Developer Console and guides it toward the plant-care task, which gives her a prompt written for her app in place of a generic template.